**Can Claude test me on a visual it just made?**

*I played with the orbit animation Claude built in our conversation and I think I get it, but I've fooled myself before. Any way to check?*

Ask Claude to turn the explainer into a quiz. It builds the quiz using the same panels as the inline visual you were working with, asks questions about what the visual shows, takes your answers, and tells you what you got right. For the orbit animation, a prompt like this works: "Quiz me on what this animation shows. Ask me what happens at different points in the orbit and tell me if I've got the trade-off right."